A computer science student has spent an evening hunting for a stray shortcut or relocated folder on his laptop, because commands that Claude runs are occasionally refused. He finds nothing out of place. His Claude Code installation is older than v2.1.260.

The message he sees, `task output swap refused`, normally means that the file where Claude Code saves a Bash command's output was redirected by a symbolic link, an extra hard link, or a moved directory. However, versions before v2.1.260 sometimes showed it when no link or moved directory was present, which would explain his empty search.

Upgrading to v2.1.260 or later is therefore one fix. If the refusal still appears after the upgrade, the other recovery steps apply, such as restarting Claude Code with `CLAUDE_CODE_TMPDIR` set to a fresh directory.